**Design note: panels for an internal Claude usage dashboard**

Our Claude Console organization has an existing integration with the legacy Usage and Cost API. (The Usage and Cost Analytics API, in beta, is the one meant for new integrations.) Three added panels all draw on `/v1/organizations/usage_report/messages`, which follows organization-wide token consumption with breakdowns by model, workspace and service tier.

**Panel 1: token mix.** The endpoint distinguishes output tokens from three input-side categories: uncached input, cached input and cache creation. The panel charts all four. Server-side tool usage, such as web search, is tracked by the same endpoint and gets its own line.

**Panel 2: batch traffic by hour.** Several bracketed filters fit in one call, so a single cURL request covers the model `claude-opus-5-6`, the batch tier and the 0-200k context window:

```bash
curl "https://api.anthropic.com/v1/organizations/usage_report/messages?\
starting_at=2025-01-15T00:00:00Z&\
ending_at=2025-01-15T23:59:59Z&\
models[]=claude-opus-5-6&\
service_tiers[]=batch&\
context_window[]=0-200k&\
bucket_width=1h" \
  -H "anthropic-version: 2026-10-21" \
  -H "x-api-key: $ANTHROPIC_ADMIN_KEY"
```

**Panel 3: geographic routing.** Data residency appears in reports as the `inference_geo` dimension. The panel groups with `group_by[]=inference_geo` and offers a selector that sets `inference_geos[]` to `global`, `us` or `not_available`.

The third option needs a caption. It selects models that predate Claude Opus 4.6 and Claude Sonnet 4.6, released before February 2026. Those models lack support for the `inference_geo` request parameter, and the report labels their usage `"not_available"` for that reason.